**anthropics/claude-ai-mcp excludes the MCP specification and SDKs**

The anthropics/claude-ai-mcp repository deals with Model Context Protocol (MCP) integration in Claude.ai, and it lists the MCP specification itself and the MCP SDKs among the things it does not cover. For the specification it points to the modelcontextprotocol/specification repository on GitHub. For the SDKs it points to modelcontextprotocol, at github.com/modelcontextprotocol.